The Ratehub Mortgage plugin, listed in the Claude marketplace for comparing Canadian mortgage rates, provides four tools:

```
get_heloc_rates
get_purchase_rates
get_refinance_rates
get_renewal_rates
```

Each name points to a kind of rate: HELOC (short for home equity line of credit), purchase, refinance and renewal. The plugin's listing also names first-time home buyers, people renewing and people refinancing as its intended users.